**Runner egress rule: hooks, SSH clones, and pushes**

The runner egress rule for Claude Code self-hosted runners blocks three kinds of traffic that skip the self-hosted Agent Proxy: lifecycle hooks' own network calls, SSH clones, and pushes that the runner makes with your own git credentials. They are blocked because they run as the runner's user. Opening a host for them opens it to sessions as well. Git fetches from Anthropic-managed git at the Anthropic API are different: they can go through the proxy, unless the runner registers directly.